A travel agency's developer adds a panel to the internal admin portal that shows the connectors in the company's Claude Enterprise organization. The path is spelled correctly and the Compliance Access Key has `read:compliance_org_data`, but each request comes back as 404 Not Found.

The first thing to check is the beta header. The Admin API's Connectors API is in beta for Claude Enterprise organizations, and every request has to include `anthropic-beta: ce-connectors-2026-09-16`. Its endpoints answer 404 Not Found when the header is missing.

```bash
curl --fail-with-body -sS \
  "https://api.anthropic.com/v1/organizations/connector_requests" \
  -H "x-api-key: $ANTHROPIC_COMPLIANCE_ACCESS_KEY" \
  -H "anthropic-version: 2026-10-21" \
  -H "anthropic-beta: ce-connectors-2026-09-16"
```

Setting the header once in the portal's HTTP client covers all connector calls. Availability has a further condition: organizations with HIPAA readiness enabled can't use the Connectors API. The compliance key's read access also depends on the Compliance API being on.